An engineer wiring research workflows for a firm opened `report-template.md` in the initiating-coverage skill of Anthropic's `anthropics/financial-services` repository and asked whether filling in that file would count as the finished report. It would not. The template is an outline, meant to be converted into a professional Word document using the DOC skill, which the file also calls the DOCX skill, and it says not to generate markdown content. The Word document needs proper formatting, styles, headers and footers, and page numbers. Styles for headers, body text, tables and charts stay consistent from start to finish. The engineer set the expected deliverable to a `.docx` file and added headers, footers, page numbers and style consistency to the review checklist.